**Error handling for Add Federation Rule Workspace: any endpoint-specific code I should catch?**

There is one named code: `sandbox_egress_restricted`, which arrives with HTTP status 403. When calling the Claude API's `POST /v1/organizations/federation_rules/{federation_rule_id}/workspaces` to enable a workload identity federation rule for a workspace, you find that code in the response body at `error.details.error_code`. Read that field to tell whether a 403 is this particular error. Your handler also needs a general path, since this endpoint, like any method, can return the API's general HTTP errors. Separately, a request that names an archived federation rule is rejected with HTTP 400.